**Is there a webinar about Asana and Anthropic working on AI agents, and can I still watch it?**

Yes. It is titled "How Anthropic and Asana transform work at scale with AI agents," and it is listed on claude.com as an on-demand webinar. Its subject is how to transform work with Claude-powered AI agents at scale. The session is billed as showing how AI agents address core enterprise use cases and as giving actionable guidance on where to start. Two speakers are featured: Tony Chang, AI Studio Product Lead at Asana, and Janak Sevak of Applied AI at Anthropic.